CoCounsel Legal, Thomson Reuters' legal AI platform, used to run separate skills one after another. After being rebuilt on the Claude Agent SDK, it plans, delegates and orchestrates across tools and content sources in real time, which lets a professional define the outcome instead of dictating every step. Anthropic's July 8, 2026 article about Thomson Reuters states that customer data remains protected and is not used to train third-party models.